**Q: Does `setNextParams()` in Java merge my changes with the latest reply from Claude?**

No. In the Java SDK's tool runner (beta), calling `runner.setNextParams()` inside the loop flags that turn as user-managed. The message that the runner just yielded is discarded instead of appended, and the next iteration sends your parameters unchanged, with nothing added from that turn.

To keep everything else the same, start from the current parameters, which `runner.params()` returns:

```java
runner.setNextParams(runner.params().toBuilder()
    .maxTokens(2048)
    .build());
```

That call resends the same conversation prefix with a new budget, which suits a retry. When you want the turn to count, you are responsible for including the assistant message and a tool result. On turns where you don't call the setter, the runner appends automatically and exits once no tool calls are left.